**The beta organization Plugins API**

The beta organization Plugins API on the Claude platform is a group of endpoints rooted at one path:

```
/v1/organizations/plugins
```

At the top level it offers five operations on Plugins: create, get, update, list and delete. Below an individual Plugin, addressed by `{plugin_id}`, further endpoints handle that Plugin's versions, its installation settings and its shares. These appear as the `/versions`, `/installation_settings` and `/shares` subpaths of `/v1/organizations/plugins/{plugin_id}`.